Getting a team's judgment to flow back to an agent automatically is the goal of closing the feedback loop. That goal appears in the description of a session from Code with Claude, published on claude.com, whose theme is teaching agents to learn from your team. Closing the loop is one of the topics that the session page lists.